The Cyber Verification Program is an Anthropic program that works alongside Enterprise Frontier Safeguards (EFS, in beta): the two can be combined. Not every program is compatible in this way, since some Anthropic access programs can't be used together with EFS. A company therefore tells its Anthropic account team or Anthropic support which programs its organizations use.